To block particular tool uses in Claude Code, write each one as a permission rule string, such as `Read(./.env)`, and put the strings in the `deny` array under `permissions`. That key is called `permissions.deny`, and it has no value until someone sets it. User, project, local and managed settings files all accept it. When a block is needed for one session only, pass the rules with the `--disallowedTools` flag instead; they apply together with the rules already in `permissions.deny`.

```json
{
  "permissions": {
    "deny": ["Read(./.env)"]
  }
}
```